Total Cost Statistics is a feature of the Cost page in the Claude Console (platform.claude.com/cost). It gives an overview of total spending for the selected period. That overview includes web search costs and code execution costs. Users who hold the Developer, Billing, or Admin role can see these statistics along with the rest of the Cost page.